**`claude-button` on a `<button>` element**

The `claude-button` class works on a submit button as well as on a link. In Claude Platform OAuth (beta), this variant serves routes that need a form submission, such as a `POST`. The button sits inside a form, the form's action is the route, and the logo, words and styles are those of the `<a>` version. A Content Security Policy with a `form-action` directive needs `https://auth.claude.com` added, since the route redirects to it.

```html
<form action="/auth/claude" method="post">
  <button type="submit" class="claude-button">
    <!-- Claude logo SVG -->
    Log in with Claude
  </button>
</form>
```